"DO NOT" constraints are instructions added to a prompt to tell Claude what to avoid. A long list of them in a single prompt does not guarantee compliance. When Claude is asked to write technical articles, for example, it may still sometimes use emojis, mention that it is an AI, or keep an unprofessional tone, no matter how many constraints the prompt contains. A chaining workflow, which adds a focused revision request, addresses this problem.